**Where's the setting to hook Sentry up to Claude Tag?**

*I have the Sentry token. What are the clicks?*

Open Organization settings > Claude Tag > Claude's connectors (https://claude.ai/admin-settings/claude-tag?access=connectors). Click **Add**, choose **Sentry**, and fill in the connect form, which asks for Claude's auth token and the allowed websites. Then click **Connect**, which saves the connector. One thing to settle before that last click: the first credential you add for a service from the Claude's connectors tab is on in every workspace and channel the moment it's saved, so decide on a narrower reach first if you want one.